**Odd one: we revoked a service account's access on Monday, yet the nightly Managed Agents deployment it created on Claude Models on Google Cloud (Anthropic managed) fired again Tuesday. Shouldn't that run have failed?**

The run went ahead as designed. A Managed Agents deployment on Claude Models on Google Cloud (Anthropic managed) has its access checked when it is created, and it doesn't re-check its creator's access on each scheduled run. The nightly schedule therefore carries on after the revocation.

To stop it, act on the deployment itself by pausing or archiving it. If the account also left a session running, that session is handled separately: send it a `user.interrupt` event by itself, and once it is `idle` you can archive or delete it.